Teams whose code lives in Mercurial, Perforce, SVN or some other non-git system can still run isolated parallel Claude Code sessions, each in a separate working copy. Git is only the default mechanism for worktree isolation. To swap it out, write one hook that builds the working copy and a second that cleans it up once the session finishes. The creation hook is named `WorktreeCreate`, and the cleanup hook is named `WorktreeRemove`.